The Zoom plugin's AI Companion Integration guide, part of the partner-built folder in Anthropic's `knowledge-work-plugins` repository, pairs each use case with the skills it needs. `zoom-mcp` handles AI-agent search and tool invocation over Zoom meeting context. `zoom-rest-api` gets summaries after a meeting, and together with `zoom-webhooks` it gets transcripts in a deterministic backend pipeline. `rtms` streams transcripts in real time, while `zoom-meeting-sdk` controls AI features in embedded meetings.